**One population question, ten extra sections**

Capital cities, GDP and other economic properties, employment data, UN Human Development Index scores and Wikipedia page hits history are not needed to name the five most populous countries. All of them still appeared in the tool output of a Claude Cookbook example published April 3, 2024, along with country names, flags, locations, geographic properties and demographics. The five-line ranking that answered the question was a small part of the text. The service behind this long response was the Wolfram Alpha LLM API, reached through the recipe's `wolfram_alpha` tool defined in Python.